`computer_toolset_20260801` must replace any earlier computer use tool version in a Messages API request to Claude Sonnet 5.6, because all earlier versions return a 400 error on that model. Migrating means putting the toolset where the old tool was, removing the beta header that the old tool used, and updating both the request and the agent loop. The loop changes because the toolset allows Claude Sonnet 5.6 to send several actions in one turn.